Priya leads a small team that makes a tutoring app for Mac computers. Her students currently leave the app to attend video lessons, and she wants the meetings to happen inside it. Before committing, she needs to know whether any guidance covers the whole job on macOS, from signing in to controlling features mid-call.

The partner-built Zoom plugin for Claude, kept in Anthropic's knowledge-work-plugins GitHub repository, has a page for this case: the Meeting SDK macOS Guide, at `partner-built/zoom-plugin/skills/meeting-sdk/macos/macos.md`. Its stated scope is macOS integration of the Zoom Meeting SDK (software development kit) for default and custom UI, authentication, joining and starting meetings, and in-meeting feature controllers. That range matches Priya's project: the interface choice, the auth step, the join and start paths, and the controllers for features used while a meeting runs.